**What triggers Access Transparency, and can I undo it?**

*We run Claude on both Google Cloud and AWS. I want to know which actions enable this.*

Access Transparency keeps a record of Anthropic personnel accessing the data it covers. After it's on, there's no turning it off. It activates one workspace at a time, and the triggers depend on the platform.

On Claude Platform or Claude Models on Google Cloud (Anthropic managed), any of three actions on a workspace does it: enabling Enterprise Frontier Safeguards (EFS, in beta), attaching a customer-managed key, or turning off Anthropic Human Review.

Claude Platform on AWS has two triggers: enabling EFS for the workspace or attaching a customer-managed key.

Your Anthropic account team can tell you which organizations and workspaces already have it.